`claude-agent-sdk` is the Python package that runs Claude in Anthropic's archived riv2025-long-horizon-coding-agent-demo repository. It supplies the core agent loop and tool invocation, and the project's hooks are registered with it. The requirement reads:

```
claude-agent-sdk>=0.1.6
```

The SDK needs the Claude Code CLI, so the project's Dockerfile installs the npm package `@anthropic-ai/claude-code` globally.